A medical writing manager once ran a software trial that nobody could evaluate, because no one had recorded how the work went beforehand. The quality team also heard about it late. She wants her AI pilot to avoid both problems.

The 90-day pilot roadmap in Anthropic's Enterprise AI Transformation Guide for Life Sciences handles both in Days 1–30, before launch.

Success metrics come first. Her team agrees on the adoption, efficiency, quality and satisfaction measures that it will track weekly, and captures a baseline so that improvement is measurable.

Guardrails go in writing during the same month. The team documents access controls, review requirements and escalation paths so that compliance and quality teams can sign off before the first user logs in.